**Taking a winning change home**

Once a variant scores well in the `/claude-api hillclimb` loop, which tunes a Claude-powered app against a fixed eval, the developer will want that edit in the repository. Clicking the variant's row in the Summary tab of the full viewer opens the diff drawer, and the hunks shown there are only directly usable if they point at real files. For that reason the diff is cut from the original file, even when the loop worked on a temporary copy, and never from scratch files in `.claude/hillclimb/`. The file behind the drawer is `vN/change.patch`.